**Selecting an organization and workspace on first sign-in**

Someone who belongs to two organizations picks one of them the first time they sign in to the Claude API's command-line tool, and picks a workspace after that. A member of a single organization only has the workspace to choose. The sign-in begins in the terminal and opens the browser. With the `ant` CLI installed, the command that starts it is:

```bash
ant auth login
```